# Design note: the boundary of Zero Data Retention for Claude Code

Zero Data Retention (ZDR) on Claude for Enterprise protects one kind of traffic: model inference calls made through Claude Code. When a developer works in the terminal, Anthropic retains neither the prompts sent nor the responses generated, except where needed to comply with law or combat misuse. The rule holds for every model available to the ZDR organization, with the caveat that some models require data retention by default.

The boundary has four edges.

**Identity.** A request counts only if it authenticates into an organization that has ZDR enabled. Signing in to Claude Code with a personal account puts the session outside the boundary, and so does using an API key from another organization.

**Product.** Chat is not Claude Code inference. Conversations on claude.ai, in Claude Desktop, and in the Claude mobile apps follow standard data retention policies even when the organization has ZDR. Cowork sessions are treated the same way.

**Administration.** User and seat management data, such as account emails and seat assignments, stays under standard retention policies.

**Third parties.** ZDR does not extend to data that third-party tools, MCP servers, or other external integrations process. If a Claude Code session passes data to an MCP server, the inference call to the model is covered, while the data that the server processes is not. Each external service's data handling practices need an independent review.